A university admissions technician uploaded a large spreadsheet of applicants to Salesforce, yet nothing is being processed. He skipped a step of the Bulk API 2.0 ingest flow, Salesforce's asynchronous way to load many rows. The salesforce-api skill in Anthropic's claude-tag-plugins repository lays out the sequence. `POST /jobs/ingest` creates the job with this body:

```
{object, operation:"insert"|"update"|"upsert"|"delete"|"hardDelete", externalIdFieldName?, contentType:"CSV", lineEnding}
```

Next, `PUT /jobs/ingest/{jobId}/batches` uploads the CSV with `Content-Type: text/csv`. Processing starts when he sends `PATCH /jobs/ingest/{jobId}` with `{state:"UploadComplete"}`, which is the call he missed; sending `{state:"Aborted"}` cancels the job. He then polls `GET /jobs/ingest/{jobId}` for a status such as `InProgress`, `JobComplete` or `Failed`. Processed rows come back as CSV from `GET /jobs/ingest/{jobId}/successfulResults`, and `/failedResults` and `/unprocessedrecords` under the same job path cover the rest.